**Should we just switch on every Claude Enterprise feature at once and let people explore?**

A gradual rollout is the recommended approach, because it lets teams build confidence without feeling overwhelmed. Anthropic's administrator guide offers one natural progression in four steps. Start with core features: Projects, Artifacts and Connectors. Move to intelligence features: Enterprise Search, which connects internal knowledge bases and documents to Claude, and Research. Next come integrations: Claude Code and Skills, the folders of instructions, scripts and resources that Claude loads for specialized tasks. Automation, meaning scheduled tasks and custom connectors, comes last. This order is a suggestion rather than a requirement.